Step two of the README for an open-source hiking-trail summarizer says to install the Python dependency, and a contributor on macOS reports that pip refuses to do it. The project calls Claude through Claude Platform on AWS, and the contributor's Python comes from Homebrew.

Homebrew Python, like other externally managed Python environments, can make `pip install` fail with the PEP 668 error `externally-managed-environment`. The README should have contributors create and activate a virtual environment before installing the Anthropic SDK with its `aws` extra:

```bash
python3 -m venv .venv && source .venv/bin/activate
pip install -U "anthropic[aws]"
```

After that, the platform's Python client, `AnthropicAWS`, is imported from the `anthropic` package:

```python
from anthropic import AnthropicAWS
```

This client for Claude Platform on AWS is in beta.